Five inputs go into judging a single buy on Polymarket: the timing, the age of the wallet, the share of the market's volume that the buy represents, the kind of market, and the size of the stake placed on long odds. Polywhaler turns them into a number between 0 and 100 called the trade score, which its plugin for Claude reports. The number describes the buy, not the trader, and a high one is not evidence of insider trading.